**Setting up company login once**

A game studio's platform engineer builds a dialogue tool on the Claude API, while the writers use claude.ai through Claude Enterprise. He wants everyone to sign in with their company login, and his checklist repeats the same setup step for every organization the studio has.

The repetition is unnecessary when those organizations are linked under a parent organization. A company with Claude Enterprise normally has this parent, which holds linked Claude Console and Claude Enterprise organizations. Single sign-on is set up on the parent and serves all of them, so he configures it at that level for both the API team and the writers.

Some other features follow the same pattern. The Compliance API, which reads records for audits, is turned on once for the parent and then applies to every linked organization.